Bringing a third-party AI notetaker or a meeting bot to a Model Context Protocol (MCP) group call is against the project's Code of Conduct. The rule holds for every meeting of a working group or an interest group. A meeting is limited to a single automated record, and that record must be the official Google Meet transcription.